**Keeping Claude's tool call in the conversation record**

Saving only the text of a Claude reply drops the tool use block, the record of which function Claude asked the code to call. Because Claude does not store conversation history, later API calls get their context from what the developer keeps in the `messages` list. A response that uses tools therefore has to be stored with its entire content structure, every block included. In Python, for example with Claude on Google Cloud's Vertex AI, the value to store as the assistant turn is `response.content`:

```python
messages.append({"role": "assistant", "content": response.content})
```